**Q: Which Zoom Phone scopes go with the Dashboard lists for detectable personal locations and for location-sharing permission?**

Each list has a read scope named after it. In the granular OAuth scopes reference of the partner-built Zoom plugin for Claude, found in the anthropics/knowledge-work-plugins repository, "List detectable personal location users" uses `phone:read:detectable_personal_location`, and "List users permission for location sharing" uses `phone:read:location_sharing_permission`. The reference gives both with an `:admin` or a `:master` suffix and never unsuffixed, so the complete strings are:

```
phone:read:detectable_personal_location:admin
phone:read:detectable_personal_location:master
phone:read:location_sharing_permission:admin
phone:read:location_sharing_permission:master
```